A scuba-training app estimates its spending from the size of each response body. Since answers began including supporting passages from the course text, those bodies have grown, and the estimate has alarmed the owner.

Body size overstates what is counted for citations in the Claude API. Internally, a model such as `claude-opus-5-6` writes citations in a standardized format, which is then parsed into cited text and document location indices. The resulting `cited_text` field is supplied for convenience and does not count toward output tokens, which makes the feature very efficient on the output side. When the app passes an answer back in later conversation turns, `cited_text` is not counted toward input tokens either. The extra cost is a slight increase in input tokens, caused by system prompt additions and by document chunking, the splitting of documents into citable units such as sentences.